**Q: We run SolidWorks and Limble. How does Claude for Manufacturing record systems like ours in the plant profile?**

The `### Systems` section has one line per category, such as ERP, CAD, CMMS (maintenance management) and Documents. Each line names whatever system the plant uses and gives a state: `live (supported)`, `live (custom)`, `file` or `none`.

Only Microsoft 365, Oracle NetSuite, Infor M3 and Autodesk Fusion can be `live (supported)`. Any other system, including both of yours, is `file` until the `custom-connector` skill has connected it, and after that it is `live (custom)`.

```markdown
### Systems

- **ERP:** Oracle NetSuite - live (supported)
- **CAD:** SolidWorks - file
- **CMMS:** Limble CMMS - file - connector options reviewed 2026-09-08
- **Documents:** Microsoft 365 - live (supported)
```